Hannah runs knowledge management at a consulting firm on Claude Enterprise. Her upload of a new proposal-writing bundle fails with a conflict, although the bundle's own name is unused and nothing similar turns up when she queries the API.

The clash is over a skill inside the bundle. Create Plugin (`POST /v1/organizations/plugins`) in the Claude Plugins API refuses a Plugin going into the organization's library marketplace, the destination when `marketplace_id` is omitted, if one of its skills has the name of an organization skill that this API does not list. The response is HTTP 409 with `error_code` `skill_name_taken`, and the conflicting name is in `details.skill_name`. Hannah has two fixes: rename the skill in her files, or remove the organization skill in claude.ai. The Plugins API is limited to Claude Enterprise organizations and excludes Claude Console organizations and those with HIPAA readiness enabled.